An in-house M&A lawyer is chasing twenty counterparties for approvals that the purchase agreement requires by a fixed date. One has declined and another has not replied. He needs to see progress and trouble in one view.

The Required Consents section of the status report from the integration-management skill, in Anthropic's claude-for-legal corporate-legal plugin, gives him that when he runs the skill with `--report`. It shows the deadline and the number of days remaining, then counts consents in five states: obtained (out of the total, with a percentage), in negotiation, outreach sent, not started, and refused.

Two flags sit below the counts. AT RISK names a counterparty that has not responded to outreach and gives the days left to its deadline. REFUSED names a counterparty that declined, with the note "PA obligation not met; escalate to outside counsel".